Two maintainers of a small mapping library want different things from automation. Tomás wants a workflow of his own design in which an AI coding tool works through a prompt he writes. Lena only wants contributors to be able to mention the assistant in a thread and get help.

They need different actions. The Claude Code Base Action, at anthropics/claude-code-base-action, is a GitHub Action that runs Claude Code within GitHub Actions workflows, and any custom workflow can be built on top of it. That fits Tomás's plan. For Lena's goal of simply tagging @claude in issues and PRs out of the box, the base action's README points elsewhere: to the Claude Code action and GitHub app at anthropics/claude-code-action.